The dashboard that Wei built on a Model Context Protocol (MCP) client shows "Stopped" the instant an operator aborts a database migration. Once, the migration kept running regardless.

SEP-1686 (Tasks, created 2025-10-20) explains the gap: `notifications/cancelled` is a notification and gives no confirmation of receipt. A task is a pollable record of a request's execution, so the requestor, Wei's client, should keep polling after cancelling:

```json
{
  "jsonrpc": "2.0",
  "id": 3,
  "method": "tasks/get",
  "params": {
    "taskId": "786512e2-9e0d-44bd-8f29-789f320fe840",
    "_meta": {
      "modelcontextprotocol.io/related-task": {
        "taskId": "786512e2-9e0d-44bd-8f29-789f320fe840"
      }
    }
  }
}
```

A `status` of `cancelled` in the response confirms the stop, and the dashboard can display it then. If the task does not reach `cancelled` within a reasonable timeframe, the client may assume that the cancellation was not processed.

These rules belong to the experimental tasks feature of the `2025-11-25` specification, recorded for history. The draft specification moves tasks into the `io.modelcontextprotocol/tasks` extension (SEP-2663).